**The top-level `cache_control` field**

Placed on a Claude API request itself, outside any content block, `cache_control` turns on automatic prompt caching. Prompt caching stores the prompt up to a point called a breakpoint so that later requests with the same prefix can reuse it. In automatic mode the system chooses that point: it puts the breakpoint on the last cacheable block, and as new turns are added to the conversation it shifts the breakpoint forward. Not every model or platform offers this mode.

```json
{
  "cache_control": {"type": "ephemeral"},
  "messages": [
    {"role": "user", "content": [{"type": "text", "text": "Hello"}]}
  ]
}
```